**I'm writing my own HTTP wrapper around the Claude API. Which headers does the call that archives a Managed Agents session thread take?**

The beta Archive Session Thread endpoint, `POST /v1/sessions/{session_id}/threads/{thread_id}/archive`, defines three headers, each marked optional:

- `anthropic-version`, a string
- `anthropic-beta`, an array of beta names
- `anthropic-workspace-id`, a string

Model `anthropic-beta` as a list in your wrapper and the other two as plain strings. A typical request sets the first two alongside its credentials:

```bash
curl https://api.anthropic.com/v1/sessions/$SESSION_ID/threads/$THREAD_ID/archive \
    -X POST \
    -H 'Content-Length: 0' \
    -H 'anthropic-version: 2026-10-21' \
    -H 'anthropic-beta: managed-agents-2026-04-01' \
    -H "Authorization: Bearer $ANTHROPIC_API_KEY"
```